**Test plan: verifying a background compaction swap in Python**

Scope: an application on the Claude API that uses the background compaction beta (`compact-2026-09-04`). It requests a conversation summary concurrently and later replaces the summarized messages with the returned compaction block. The function under test is:

```python
def swap_in(history, summary, sent):
    if summary.stop_reason == "compaction":
        history[:sent] = [{"role": "assistant", "content": summary.content}]
```

The `pending` variable mentioned below is the `Future` for the in-flight compaction request.

**Case 1: the count is captured at send time.** Check that `sent` equals the number of messages in the compaction request. The history grows before the result is used, so a count taken later would cause the swap to remove newer turns.

**Case 2: later turns survive.** Send messages 1 to 5, append 6 to 8, then deliver a response whose `stop_reason` is `"compaction"`. Expect the block followed by 6, 7 and 8. Code copied from the regular compaction loop fails here, since that loop replaces the whole history.

**Case 3: no summary.** Deliver a response with any other `stop_reason`. No summary was produced, and the request counts as failed. Expect the full history to be untouched, and expect the application to be free to start a new compaction request.

**Case 4: completion between turns.** Make `pending.done()` return true at the top of a turn. Expect the swap to happen before that turn's request is sent.

**Case 5: the loop ends first.** Finish the conversation loop with the request unfinished. Expect the program to block on `pending.result()` and swap before it saves or continues the conversation, so the summary isn't lost.